**Bucket replacement in Enterprise Frontier Safeguards on Google Cloud**

Replacing an Enterprise Frontier Safeguards (EFS, in beta) bucket on Claude Models on Google Cloud (Google managed) takes a platform four steps:

1. Respond to the bucket's open Safety Cases, the cases created when automated review finds possible misuse, and wait until they close.
2. In the platform's Terraform file `main.tf`, add a second module block and output under new names, then run the Terraform commands again.
3. Set up notifications for the new bucket.
4. Sign in as an admin and save the new bucket.